**Separating approval replies from chat in a channel**

An inbound message like `yes abcde` is a permission verdict, while ordinary text is chat for Claude. The TypeScript sample Claude Code channel `webhook.ts` rejects disallowed senders first and only then tells the two apart. Verdicts become `notifications/claude/channel/permission`, carrying the ID in lowercase as `request_id` and `'allow'` or `'deny'` as `behavior`. The deciding pattern, `/^\s*(y|yes|n|no)\s+([a-km-z]{5})\s*$/i`, is stored as `PERMISSION_REPLY_RE`. Channels are research preview MCP servers that Team and Enterprise organizations must switch on. Non-matching bodies take this path:

```ts
const chat_id = String(nextId++)
await mcp.notification({
  method: 'notifications/claude/channel',
  params: { content: body, meta: { chat_id, path: url.pathname } },
})
```